An insurance-quote assistant feels slow on some afternoons. Its developer reaches Claude through Google Cloud and has wrapped every call in hand-written timers that log to a text file, separate from the company's tracing system.

API tracing is the built-in alternative. On December 15, 2026, it became available on Claude Models on Google Cloud (Anthropic managed). The API exports spans for the organization's requests to an OpenTelemetry destination.

Setup takes someone with the `roles/claude.admin` role. That person adds an OpenTelemetry destination, either in the Claude Console or with the Admin API, and the API then exports spans for the requests to it. The December 15 release named the Anthropic managed offering, so the developer should confirm that the assistant uses that one and not Claude Models on Google Cloud (Google managed).